**Our plugin marketplace repo has several git submodules. Will everyone who adds it in Claude Code download all of them?**

Not necessarily. When someone adds your marketplace, Claude Code clones the repository and fetches only the git submodules that hold plugin files. This behavior requires Claude Code v2.1.295 or later.

As the owner, you control which submodules get fetched through where you place each plugin. For a plugin in a subdirectory, Claude Code fetches the submodules inside that plugin's directory and a submodule that contains it. For a plugin at the marketplace root, the directory containing `.claude-plugin/`, it fetches every submodule in the repository once any of the plugin's files refers to a path inside one of them.